**Newbie question: if `size_bytes` is tiny and `media_type` looks harmless, can my Inference hooks server just allow the upload?**

Those fields are too weak to carry an allow. In a file frame, the request Anthropic sends for an upload under file checks (beta, Claude Enterprise only), the caller chooses `file_name` and can influence both `media_type` and `size_bytes`. None of the three has to match the real file. Anthropic may also clean or shorten the name, so it can differ from what the member supplied.

While you're building, watch what you log too. `file_name`, `actor`, and `content` can all hold personal data, so keep them out of general-purpose logs.